Null checks won't catch missing tool metadata in Inference hooks tool call frames, because Anthropic drops unknown or inapplicable fields entirely. A Claude Enterprise organization's AI security server can count on `type` alone. It finds `tool_type` on all platform tools and certain client tools, `toolset_name` on some tools, and `origin` on some third-party tools, always paired with `verified_origin`. Together they indicate the tool's runner or provider, not its reach. The object holding them, on every `tool_use` block, is `tool_info`; a full third-party example:

```json
{
  "type": "third_party",
  "toolset_name": "crm",
  "origin": "https://mcp.crm.example.com",
  "verified_origin": true
}
```